A green pipeline can hide a problem when fewer tests are executing than before, and that combination points to a bug in skipping or filtering instead of in the tests themselves. The way to detect it, after someone reports "tests not running", is to compare which tests ran on the current build with which ran on the last good one. Anthropic's On-Call Kit calls this the silent-skip check in its worked-example test-failures reference, a file of fictional content.